For legal teams that want to run an entire matter end-to-end, across jurisdictions, languages, and every stage of legal work, the Claude Marketplace listing for Legora points to one named system. The listing calls it "the agentic operating system for legal work," and its name is Legora aOS™. Both the description and the scope are the wording of Legora's listing.